A travel planning app has a lead agent named "Trip planner" that should spawn copies of itself, one per city. The developer considers creating a duplicate agent called `self`, and has also named both the hotel helper and the flight helper "Searcher".

Both choices break the naming rules for a Claude Managed Agents multiagent session (beta). The roster, the list of agents a coordinator can delegate to, needs unique names, and no agent should be named `self`. Copies of the coordinator come from a `{"type": "self"}` entry. In Python, this argument goes to `client.beta.agents.create()`:

```python
multiagent={"type": "multiagent_20261001",
            "subagents": {"type": "enabled",
                          "predefined_agents": [hotels.id, flights.id, {"type": "self"}]}},
```

The coordinator sees that entry under its own name, "Trip planner". The helpers need distinct names such as "Hotel searcher" and "Flight searcher", because the coordinator picks agents by name and description.